**Q: I changed a setting in the Enterprise Admin Console. How long until my developers' Claude Code picks it up? Do they all need to restart?**

Usually they don't. For a developer who is signed in to your organization, Claude Code fetches the current console settings at every start. A session that's already running checks again once an hour, and most changes take hold in it with no restart.

Three kinds of change wait for the developer's next start of Claude Code:

* your connection, meaning the provider or gateway on the **Connection** page
* your **Model list**
* your OpenTelemetry export

So if you switched gateways or edited the **Model list**, developers with open sessions get the change only after they exit Claude Code and start it again.